**Directing an agent's finished work to an S3 folder**

To have the model told that completed files belong in a particular S3 folder, a Claude Managed Agents session on Amazon Bedrock (beta API) flags that folder in its Create Session request. The folder has to be mounted with `mount_as` set to `read_write`. Leaving the flag out, or sending null, means false. The flag is `is_output`, set to true on the `s3_mount` resource.

```json
{
  "resources": [
    {
      "type": "s3_mount",
      "mount_as": "read_write",
      "mount_path": "/mnt/deliverables",
      "region": "us-east-1",
      "s3_uri": "s3://my-bucket/deliverables/",
      "is_output": true
    }
  ]
}
```